Someone who needs to explain their Claude Code usage to a manager, or who is preparing a self-review, has a plugin built for that purpose. It produces a personal impact report about the individual's own use of Claude Code. The plugin is called Receipts, and it is listed in the Claude plugin marketplace.